# Archive or repository: choosing a marketplace validation endpoint

The Plugins API, available only to Claude Enterprise organizations without HIPAA readiness enabled, has two endpoints for validating a plugin marketplace. The choice follows from where the content is.

| Your marketplace is | Endpoint |
|---|---|
| In a public GitHub repository | Validate Plugin Marketplace Repository |
| A directory you can upload as a `.zip` | Validate Plugin Marketplace Archive (`POST /v1/organizations/plugin_marketplaces/validate_archive`) |

**Identifying what was checked.** The report has two fields for this, `commit_sha` and `ref`. For a repository, `commit_sha` is the commit that was read. For an upload it is the commit written in the archive's comment, as a Git host's download records it, and that value is not verified. An archive with no recorded commit yields null. The `ref` field, which can name a branch for a repository, is null for every uploaded archive.

**Outside plugin sources.** Uploading a `.zip` does not give the validator access to private code the marketplace points to. When a plugin's source is outside the marketplace, the archive endpoint fetches it from GitHub anonymously, and a private source is reported as not found or as needing a GitHub sign-in. A source hosted anywhere other than GitHub is left unfetched, with a note in the report that the check happens at the real synchronization into claude.ai.

**Throughput.** Switching endpoints buys no extra capacity. Archive and repository validation draw on one shared limit of 10 requests per minute per organization. Each request, although the archive call is a `POST`, also counts toward the 300 per minute shared by Plugins API `GET` requests.